**I set `defer_loading: true` on a tool, so I can edit its definition at any point without affecting preserved thinking. Correct?**

Only partly. The exemption has an end point. On models that run the Claude API's prefix check (the test that the conversation before a replayed thinking block is unchanged), such as Claude Fable 5.1, a tool marked `defer_loading: true` sits outside the tool comparison until something references it. After that first reference the exemption is over, so treat the tool like any other, where name, description and `input_schema` are compared and an edit invalidates earlier thinking as `tool_schema_changed`. The safe habit is to freeze every tool's text, deferred or not, for the life of the conversation.